**Moving a service from an EKS pod to an ECS task**

*The pod reaches the Claude API with a Kubernetes projected token through Workload Identity Federation (WIF). After the move to ECS, can the auth stay as it is?*

No, it has to change. The projected-token path functions only inside a pod, and an ECS task isn't one. ECS tasks, Lambda functions, and EC2 instances use the AWS STS `GetWebIdentityToken` path, which works wherever the workload has AWS credentials.

EKS is the one environment with a choice. STS is the recommended option there too, while the projected token's appeal is that it takes fewer configuration steps. You could switch the pod to STS before migrating, because the same STS integration covers both EKS and ECS.